Once a Microsoft Ads account has been audited, the findings can be turned into a Bing PPC optimization roadmap, ordered by priority, that carries evidence, names owners, proposes tests and sets check dates. In the Microsoft Ads Optimizer plugin made by Automations.app, the skill that does this conversion is microsoft-ads-action-plan.